**My search agent uses the code execution tool. How do I keep its sandbox state from one API call to the next?**

Pass the container ID back. In a Messages API agentic search loop built on the `code_execution` server tool, a response can carry a `container` object that identifies the code-execution sandbox. Copying its ID into the next request lets sandbox state survive across turns. The Claude Cookbook's agentic search harness (Anthropic Python SDK, `anthropic >= 0.111.0`, beta Messages endpoint) does this after every response:

```python
with client.beta.messages.stream(**request) as stream:
    response = stream.get_final_message()

if getattr(response, "container", None) is not None:
    request["container"] = response.container.id
```

Here `request` is the dictionary of arguments reused for each call. The `getattr` check updates it only when the response actually includes a container.